**Managed Agents data handling: ZDR and HIPAA**

Claude Managed Agents (beta), including its session budgets, is not eligible for zero data retention (ZDR). The one exception is self-hosted Managed Agents under Legacy ZDR. Sessions are stateful resources, and their transcripts persist until you delete them. Managed Agents is also not eligible for HIPAA, a status that holds for all of its sub-features. The applicable endpoints are `/v1/agents`, `/v1/sessions` and `/v1/environments`.